**`authServerMetadataUrl` in Claude Code**

`authServerMetadataUrl` points Claude Code at one specific OAuth authorization server metadata URL, bypassing the default discovery chain for a remote Model Context Protocol (MCP) server. It belongs in the `oauth` object of the server's config in `.mcp.json`, and the URL must use `https://`. The `scopes_supported` value at that URL overrides the scopes that the upstream server advertises. Set it when the MCP server's standard endpoints error or when discovery should go through an internal proxy.

```json
{
  "mcpServers": {
    "my-server": {
      "type": "http",
      "url": "https://mcp.example.com/mcp",
      "oauth": {
        "authServerMetadataUrl": "https://auth.example.com/.well-known/openid-configuration"
      }
    }
  }
}
```